When an agent session on Claude Managed Agents stops to wait for a tool approval, a custom tool result or the next message, a subscribed endpoint is told in a short JSON document with no session state in it. The receiver fetches the session for current details. What arrives has this shape:

```json
{"type": "event", "id": "whe_9d5c1f7e...", "created_at": "2026-03-18T14:05:22Z", "data": {"type": "session.status_idled", "id": "session_01XYZ...", "session_id": "session_01XYZ...", "organization_id": "8a3d2f1e-...", "workspace_id": "c7b0e4d9-..."}}
```

This is the `session.status_idled` webhook payload. One of its fields, `data.id`, is deprecated. With async tools, the event might not fire for a call that waits on the application.